**Total beginner question: what is the "agent toolset", and whose computer is it running on when I use Claude Managed Agents with Amazon Bedrock?**

The agent toolset is the name for an agent's built-in tools. With Claude Managed Agents on Amazon Bedrock, which is in beta, those tools run in a sandbox that has two possible homes: your own AWS account or your own machine. In your AWS account, Amazon Bedrock AgentCore Runtime runs the tools.

You pick the sandbox session by session. For instance, you might start one session with its tools on your workstation while you experiment, then start the next with its tools in your AWS account. The choice is made when you create the session, by setting its `environment_id` to the sandbox's Amazon Resource Name (ARN).